**Does the Zoom plugin's Rivet example start the server first and attach event listeners afterwards?**

It does the reverse. In the getting-started pattern of the Zoom plugin in Anthropic's knowledge-work-plugins repository, the `chat_message.sent` handler is registered on the `TeamChatClient` instance first, and only then is the server started with `await teamchatClient.start()`. The returned value is kept as `server`, and its address is logged:

```javascript
teamchatClient.webEventConsumer.event("chat_message.sent", ({ payload }) => {
  console.log("event", payload);
});

const server = await teamchatClient.start();
console.log("rivet server", server.address());
```

Logging `server.address()` is the last step in the example's async function.